**Q: Claude in Chrome: `save_to_disk` on screenshots did nothing for me. Fixed?**

It was fixed in Claude Code 2.1.211. Before that release, `save_to_disk` on Claude in Chrome screenshot actions did nothing, which matches what you saw. From 2.1.211, a screenshot action with `save_to_disk` writes the image to disk and returns the path to the saved file. The same release made a second change to Claude in Chrome that concerns files: it hardened the validation of file-upload paths. If screenshots still aren't being written, confirm that your Claude Code version is 2.1.211 or later.